**Q: What protects the page where people type their sign-in code for the Claude apps gateway?**

That page is the device-verification page at `/device`, where a developer enters the `user_code` during the RFC 8628 device-grant sign-in from Claude Code. The Claude apps gateway enforces two controls on it: same-origin POST, and a per-IP rate limit per RFC 8628 §5.1. The code itself is 8 characters drawn from a 20-character alphabet, about 2.56×10¹⁰ combinations, and it expires after 10 minutes. You can configure the per-IP limits on the device-grant endpoints with `rate_limits`. They apply only to the sign-in flow and not to inference.